`DELETE /v1/user_profiles/{id}` has a routing condition once you've archived the Claude Platform workspaces that had the end customer's user profile attached: send it through a workspace that isn't archived. The Claude API might still respond with a `400`. In that case, follow the error's message, which can state a time to wait before you retry. The delete is permanent.